Before her students install anything for a Kotlin course, Mrs. Adeyemi checks who is behind it. One student has suggested an add-on that gives Claude code intelligence for Kotlin, and she wants to know whether anyone has confirmed who made it and where the class can find it.

The add-on is the Kotlin LSP plugin, and its page in the Claude marketplace answers both questions. Its developer tier is shown as Verified. The marketplace explains that Verified plugins come from developers whose identity Anthropic has verified, so the label is a statement about the identity of the developer. The page also places Kotlin LSP in two categories, Engineering and Code. Mrs. Adeyemi can tell her class to look for Kotlin LSP, filed under Engineering and Code, and to check that its developer tier reads Verified.